# Reviewer's Audit: Questions to Ask of One Round in a Claude Eval Hill-Climb

Use this audit on a single round of hill-climbing, the loop of editing a Claude-powered app and re-running a fixed eval. The examples assume a hypothetical SQL-generation assistant.

**Does the delta come with a mechanism?**
Pass: the author shows that the new schema-lookup step engaged more often, or lists particular cases that flipped in the traces. Fail: "the score went up." Every delta needs evidence of this kind.

**Is the prompt change proportionate?**
Pass: the edit's scope reflects how many cases show the failing behavior, and the motivating traces are cited. Fail: the prompt was rebuilt around one memorable bad query. Generalizing from a lone case lowers scores more often than any other mistake. Also fail the round if the text of failed cases was pasted in where a description of the behavior belonged.

**Were any zeros removed, and under what rule?**
A scrub predicate identifies anomalous zeros, for example an attempt that finished with score 0 in far less wall-clock time and far fewer requests than the task normally needs at minimum. Pass: the rule was registered before scores existed, and raw and scrubbed results appear together. Fail: the rule was chosen after seeing the numbers, or only the scrubbed figure is shown.

**Could the proposer be rebuilt tomorrow?**
This applies when the proposer/analyzer, which reads failures and suggests changes, runs as a separate long-lived session. Pass: the traces and scores it received, along with its rationale for this change, are saved under the flow directory that holds the loop's working record. Fail: they exist only inside that session, so an interrupted loop could recover the scores but not the proposer.